Employment rules can differ by jurisdiction, which affects hires, terminations, worker classification and written policies. One plugin in the Claude marketplace is described as checking hires and terminations for risk flags specific to the jurisdiction, applying the controlling state test to classify workers, and adding state supplements to drafted policies where the law differs. The same plugin runs internal investigations and follows leave deadlines so they are caught before being missed. It is listed under the name Employment Legal.